**Supporting sync and async callers in anthropic-sdk-python**

When a feature of the Anthropic Python SDK must work both synchronously and asynchronously, the pure logic is written once and shared by two thin wrappers. A single function that branches on a mode flag or on `inspect.isawaitable` is ruled out by the repository's CLAUDE.md. The result is matching pairs of classes, among them `BetaFunctionTool` with `BetaAsyncFunctionTool` and the clients `Anthropic` with `AsyncAnthropic`.